**Making a doubt travel with the variant**

A doubt about an LLM judge's score should stay with the variant it concerns. Suppose round 3 of hill-climbing a Claude-powered app scores implausibly high for what was changed. The concern is written as one line in that round's `summary.json`:

```json
{ "suspicious": "Gain exceeds what the round 3 edit explains; judge may favor the added closing summary" }
```

Anyone who opens the full report viewer then sees a warning badge for it. In `/claude-api hillclimb`, the field that carries this note is `suspicious`.